**How Claude Platform identifies an AWS KMS key**

An ARN is what identifies an AWS KMS key when it is registered as a customer-managed encryption key (CMEK) through the Claude Platform Admin API. Copy the ARN when you create the key in AWS, then place it in the `kms_arn` field next to the provider type. With the Python SDK and `client = anthropic.Anthropic()`:

```python
provider_config = {"type": "aws", "kms_arn": "<key-arn>"}

external_key = client.organization.external_keys.create(
    display_name="<friendly-name>",
    geo="us",
    provider_config=provider_config,
)
```

Claude Platform on AWS is a separate case with a different setup procedure.